**Our on-call engineer wants to hedge every Claude API request to kill the slow tail. I'm hesitant. Who's right?**

Neither of you can know until you find out why the slow tasks are slow. A hedged request, a second attempt for a task that reaches a deadline, is the lever for variance. Tasks that are slow because the work is long call for limits and signals. Stalls call for retry settings, rate-limit headroom and moving compaction off the user's path.

These fixes have prices. A hedge adds the cost of a second attempt for each task that reaches the deadline. A limit has a cost as well, because a stop that fires costs an answer. Diagnose the outliers, then pick the matching lever.